A portfolio manager looking at a table of peer companies wants to see the whole spread for each column, both for operating results and for valuation.

The comparable company analysis built by the `/comps` command in Anthropic's anthropics/financial-services repository gives every metric five summary statistics. The Operating Statistics section and the Valuation Multiples section carry the same set: Maximum, 75th percentile, Median, 25th percentile and Minimum. The output template computes them with Excel formulas, shown in its rows like this, where `=QUART` stands for the quartile formula:

```
Maximum  =MAX
75th %   =QUART
Median   =MEDIAN
25th %   =QUART
Minimum  =MIN
```

She can therefore place a company's EBITDA margin and its EV/EBITDA multiple (enterprise value over EBITDA) against the same kind of range.